# Decision guide: JWT Assertions or client secrets under MCP SEP-1046

A team building machine-to-machine authorization for the Model Context Protocol (MCP) needs a way for a client to authenticate without a person signing in. SEP-1046, an MCP proposal created on 2025-07-23, described the OAuth client credentials flow for this purpose and deliberately narrowed it to two options. Its stated goals for the restriction were maximum interoperability and minimal SDK complexity.

| Option | Standing in SEP-1046 | Reason given |
| - | - | - |
| JWT (JSON Web Token) Assertions as per RFC 7523 | RECOMMENDED | An asymmetric method, in line with the patterns established by OAuth 2.1 |
| Client secrets via HTTP Basic authentication | Allowed | Maximum compatibility with existing systems |

**When the deadline is close.** SEP-1046 expected implementers who had to ship as soon as possible to pick client secrets in most cases, because they were already widely supported.

**When existing systems set the limits.** Client secrets were permitted precisely for compatibility, so using them stayed within the proposal even though they were not the preferred choice.

**When planning further ahead.** The proposal called the JWT Assertion pattern the longer-term direction and gave it the RECOMMENDED label.

**When mTLS (mutual TLS) is on the table.** SEP-1046 did not include it, and it included no other option beyond the two in the table.

SEP-1046 has Final status and records the design as it was accepted. Later protocol changes are not reflected in it, so a team should confirm its choice against the current MCP specification and changelog.